**An upload through a symlink is judged by its target**

Picture a symlink in `/task/uploads` that points to a file outside every permitted directory. An upload of that link is rejected by the beta browser toolset in the Anthropic Python and TypeScript SDKs when a file policy is set, because the SDK follows symlinks while resolving the path and tests where it leads. The permitted directories are called upload roots, set by `upload_roots` on `BetaLocalFilePolicy` in Python or `uploadRoots` on `BetaNodeFilePolicy` in TypeScript.